**What `authorization_servers` must list behind a tunnel**

In the MCP server's `/.well-known/oauth-protected-resource` document, `authorization_servers` has to include the hostname of the authorization server's tunnel route, or sign-in can fail. The check applies to a Claude Enterprise MCP tunnel under specific conditions: the OAuth authorization server is inside your network or its source-IP allowlist blocks Anthropic, it has a route on the tunnel, and split metadata is in place. A missing hostname means editing the document. With the hostname listed, the Owner uses the standard steps for adding a custom connector.